A developer who has made a great many artifacts in Claude downloads his data export and finds several ZIP files. He extracts them all into one directory with a single command, and the artifact list comes out shorter than he expected.

The likely cause is how he unpacked them. A large Claude data export may split the list of artifacts across several ZIP files, and the parts may overwrite each other when they land in the same place. The fix is to unzip each file into its own folder, so that every part of the list survives. If the list still lacks some items after that, two exclusions may explain it: deleted artifacts and legacy artifacts (made in a chat before September 16, 2026) are never on the list.